Asking `GET /v1/compliance/apps/sessions/remote` for only the sessions of one Cowork scheduled task is not possible in the Claude Enterprise Compliance API, because no such filter exists. Each record can carry a `trig_`-prefixed ID for the task whose run started it, with no name or schedule attached, and the task behind that ID may be gone. An empty value does not rule out task activity either. The field, `scheduled_task_id`, is `null` whenever no task is recorded.